Imagine a platform that makes Claude API requests for many end customers alongside its own. For Anthropic to restrict or ban one of those customers specifically, it has to be able to tell whose traffic is whose. The platform makes this possible by including an identifier on each request sent on a customer's behalf, every time. That identifier is the end customer's user profile ID, a value like `uprof_011CZkZCu8hGbp5mYRQgUmz9`.